**Worked example: scroll, pause, then read the page**

This example follows three calls to the browser toolset of the Claude Messages API. Every such call is a `tool_use` block with `type: "tool_use"`, an `id` string, a `caller` of type `ToolUseCaller`, an `input` shaped for the action, a `name` for the action, and `toolset_name: "browser"`. The snippets leave out `id` and `caller` for brevity.

The first call scrolls down at a point in the viewport. The `target` of `scroll` has to be a coordinate target, and `scroll_direction` may be `"up"`, `"down"`, `"left"` or `"right"`.

```json
{
  "type": "tool_use",
  "name": "scroll",
  "toolset_name": "browser",
  "input": {
    "scroll_direction": "down",
    "target": {"type": "coordinate", "x": 400, "y": 300}
  }
}
```

Next comes a pause. The `wait` action reads `duration` as seconds and allows values from 0 to 30.

```json
{
  "type": "tool_use",
  "name": "wait",
  "toolset_name": "browser",
  "input": {"duration": 2}
}
```

The last call runs JavaScript. `javascript_exec` executes the code in `text` in the page context, where it can reach the DOM, `window` and the page's variables, and it hands back the value of the last expression.

```json
{
  "type": "tool_use",
  "name": "javascript_exec",
  "toolset_name": "browser",
  "input": {"text": "2 + 3"}
}
```

The code is simply the expression to be evaluated, here one whose value is 5. Writing `return` in front of it is not allowed. Across the three blocks, the `name` and the shape of `input` change, while `type` and `toolset_name` stay fixed.